**SDK tracing or API tracing for Claude: do I have to pick one?**

No. OpenTelemetry tracing on Claude Platform can be set up as SDK tracing, as API tracing, or as both at once. SDK tracing gives you spans (the steps of a trace) from the Anthropic SDK, and API tracing gives you spans from the Claude API.

With both in place, a request's SDK spans and API spans show up together in one trace, and you capture everything that either kind captures. For instance, client tools run by the tool runner are visible only to SDK tracing, and server tools run by the API are visible only to API tracing. An application that uses both kinds of tools sees all of them when both kinds of tracing are set up.